**Platform availability of Claude OpenTelemetry spans**

Claude SDK spans, the OpenTelemetry spans emitted inside your process, are available on four platforms: the Claude API, Amazon Bedrock, Google Vertex AI and Microsoft Foundry. API spans, the server-side spans that cover work inside a request such as model runs and server-side tools, are available on the Claude API only. Both SDK spans and API spans were in beta as of October 13, 2026.